**Q: So Claude Haiku 4.5 shuts off on October 15, 2026, right? I put it in the team calendar as the cutoff.**

Relabel the calendar entry. The commitment for Claude Haiku 4.5 is retirement "not sooner than October 15, 2026." That makes the date a lower bound: Anthropic will not retire the model before then, and the wording doesn't say that retirement happens on that day.

The model's lifecycle status is Active (legacy). It was released on October 15, 2025, it is still available, and Claude Haiku 5.5 is now the current Haiku model. Anthropic suggests that you consider migrating to Claude Haiku 5.5. Lifecycle status and retirement commitments for every Claude model are on the Model deprecations page, https://platform.claude.com/docs/en/about-claude/model-deprecations.